**Since file analysis runs in a local VM, my attachments never leave my computer, correct?**

Not correct. Advanced file analysis in Chat in Claude Desktop on third-party (3P) runs code in a local virtual machine, but file content leaves the device by the same routes as the rest of the conversation. What Claude reads becomes part of the conversation, and the conversation goes to the configured inference provider. If Claude reads rows parsed from an attached spreadsheet, those rows go to the provider too.

Conversation history is stored on your device, with nothing synced to a server. Separately, in Claude Desktop 2.42304.0 or later, sandbox commands can reach hosts in `allowedEgressHosts` and can upload anything the sandbox can read to a listed host.